**Reviewing features for a checklist: Claude strict tool use and HIPAA. Eligible, yes or no?**

Yes, with one condition. Strict tool use, the Claude API option that enforces a tool's JSON Schema when its definition includes `strict: true`, is HIPAA eligible. The condition is that protected health information (PHI) must not be included in tool schema definitions. Eligibility does not extend PHI protection to the `input_schema` you send with a tool. The API caches compiled schemas separately from message content, without the PHI protections that prompts and responses get. So the checklist entry should read "eligible, provided tool schemas contain no PHI." Any PHI belongs in message content instead.